**Workspace creation stalls or the bucket can't be picked**

Two problems can interrupt an admin who is creating a Claude Platform workspace with the Enterprise Frontier Safeguards beta. If the Claude Console doesn't finish creating it, contact your Anthropic account team. If your bucket can't be chosen, verify first that **Test setup** passed, and go to the account team when that doesn't help. Skipping the bucket is no workaround, since creation depends on one being selected under **Sealed Safety Data storage**.